Samuel is assembling a team of agents for a grant-writing nonprofit. He wants to point to one agent by its ID, refer to another by version, list the agent itself, and include an advisor. He is unsure whether all four can be expressed.

They can. In the beta Managed Agents Sessions API on the Claude platform, an entry in a multiagent roster has the type `BetaManagedAgentsMultiagentRosterEntryParams`, which accepts four forms:

- a plain string holding an agent ID
- `BetaManagedAgentsAgentParams`, a versioned agent reference
- `BetaManagedAgentsMultiagentSelfParams`, which stands for `self`
- `BetaManagedAgentsAdvisorParams`, an advisor

An advisor is a model that the session's primary thread may consult mid-turn. Samuel uses the string for the first agent, the versioned reference for the second, the `self` form for the third entry and the advisor form for the last.